**Q: What feedback does a diff review playground give while I'm working? And can I fix a comment after I've saved it?**

The diff review template of the playground skill, in the playground plugin of anthropics/claude-plugins-official, lists four interactive features, and editing is one of them: previously saved comments can be edited. The other three are visual cues. Hovering over a line shows a "Click to comment" tooltip. Lines with saved comments carry a 💬 badge as a comment indicator. Copying triggers a toast notification that reads "Copied to clipboard!" as feedback on the copy.